**How to block Microsoft Purview sensitivity labels in Claude Enterprise**

Label blocking stops Claude from acting on files and email that carry chosen Microsoft Purview sensitivity labels, the classifications a company applies to its files and email. Owners in a Claude Enterprise organization set it up.

**Step 1: Connect the tenant.** In Organization settings, connect your Microsoft Entra tenant.

**Step 2: Pick the labels.** Choose which sensitivity labels to block. You keep only one list, because the same list covers both the Microsoft 365 connector and the Claude add-ins for each Office app.

**Step 3: Know where the block applies.** Claude won't act on files and email with those labels in the Microsoft 365 connector or in Claude for Excel, PowerPoint, Word, and Outlook.

**Step 4: Know what a block looks like.** It shows up differently on the two surfaces. If Claude tries to open a blocked file or email through the Microsoft 365 connector, Claude receives a notice instead of the content. In the add-ins, the person sees a message that Claude is unavailable for that document or email.

**Step 5: Review the limits.** Blocking depends on the labels Microsoft reports, and it doesn't cover all files or surfaces. Anthropic directs customers to its Help Center for the limitations.

Adding a label to the list doesn't change anyone's access in Microsoft 365. An employee who could open a labeled spreadsheet in Excel before the block keeps that access afterward, and the difference is that Claude for Excel is unavailable for that document.